A security reviewer reading a pull request asks what happens when Claude, running in an automated job, tries a tool that needs approval and was never put on the permitted list. For the anthropics/claude-agent-sdk-python repository, CLAUDE.md answers with auto permission mode.

Every GitHub Actions step that runs the Claude Code action, whether through `uses: anthropics/claude-code-action` or a local action with a `claude_args` input, passes this in `claude_args`:

```
--permission-mode auto
```

A tool call that needs permission and that the allowed tools do not cover then runs only if Claude Code's safety review passes it. This depends on using `claude-opus-4-6` or a newer model, since older ones fall back to the default permission mode.

The reviewer checks two further points from CLAUDE.md: the step allows only the tools the job needs, and any `--disallowedTools` list it had is still there.